Marcus is reviewing a pull request against a Model Context Protocol (MCP) extension in Beta. The author deleted nothing: the patch adds one mandatory field and changes what an existing flag means. The description says "harmless, no announcement needed."

By MCP's definition, both edits are breaking changes. For extensions, a breaking change is any modification that would cause existing implementations to fail or behave incorrectly. That includes removing or renaming fields, changing field types, altering the semantics of existing behavior, and adding new required fields.

Marcus can suggest an additive alternative, such as a new optional field or a capability flag in the settings object, which Beta prefers. If the edits stay, they should be batched, announced in the Working Group or Interest Group first, recorded in a changelog, and marked by adding or incrementing the `revision` string in the settings object.